A hash and a path may sit where you expected a long text argument in a connector call's `input`. In some organizations, Claude sends that text through a file, and the Compliance API's remote session transcript (Claude Enterprise) shows `sha256:<hash>:<path>` there. Uploads and attachments are referenced the same way but never get their own entry. Text entries can be absent too, for instance if the text was edited before sending, the call was denied, the user stopped Claude, or a self-hosted runner pool ran the session. Otherwise each reference's text closes the `tool_result`, under `[Text from file sha256:<hash>:<path>]`.